While documenting the infrastructure of a language-tutoring app, a developer needs to draw how Anthropic gets into the Amazon S3 bucket that holds the workspace's safety data. He has to name which outside account connects and which identity does the work.

In customer-owned storage for Enterprise Frontier Safeguards (EFS), a beta on Claude Platform, access goes through IAM roles that you create in your own AWS account. Anthropic assumes those roles from its AWS account, `804820989669`. It then operates in Amazon S3 and AWS KMS as those roles.

His write-up therefore shows `804820989669` as the account that assumes the roles, and the roles as the identities that act on the bucket and its key. CloudFormation or Terraform users get the roles from the same setup file that creates the bucket and KMS key.